A reviewer checking an upgrade to the `anthropic` Python SDK 1.x may see `await` added to `raw.text()` only because of the function the line sits in. That evidence is insufficient. Body reads on a `.with_raw_response` result need `await` exactly once when the call is async, and never twice. Two things show that it is async: the `.with_raw_response...(...)` call is itself awaited, or the accessor hangs off `AsyncAnthropic` or another `Async*` platform client.